# Decision guide: "Microsoft 365 isn't working in Claude Desktop"

A member of a Claude for Government organization reports that the Microsoft 365 connector in Claude Desktop, which lets Claude read their Outlook, OneDrive, SharePoint, and Teams content, has failed. Ask what they see on screen and follow the matching branch.

**No Microsoft 365 entry appears at all.** The connector stays off for a member until a **Microsoft 365** card holding both a **Tenant ID** and a **Client ID** is in effect for them. An administrator completes the card on the Config page, and the member restarts Claude Desktop. If the entry still doesn't show, look the member up to learn which level's card applies to them.

**The entry exists, but Claude says it can't reach Outlook, OneDrive, SharePoint, or Teams.** The member either disconnected the connector or switched it off during an earlier chat, and new chats keep it off until it is turned on again. They open **Plugins > Connectors** (**Customize > Connectors** on earlier versions), select **Connect** if that button is offered, and then turn on **Microsoft 365** from the **+** menu of a new chat.

**Sign-in stops with `AADSTS700016`.** The **Client ID** or **Tenant ID** on the Config page matches no application in the chosen **Azure cloud**. Compare both IDs with the application's Overview page in Microsoft Entra, and check that **Azure cloud** names the cloud where the application was registered.

**Sign-in or a Microsoft 365 call ends in a network error with no `AADSTS` code.** The member's device can't reach the Microsoft Entra or Microsoft Graph host for the tenant's Azure cloud. Allow outbound HTTPS from the device to those hosts.